Archive a Credential, a beta endpoint of the Claude API, has an example 200 response with nine top-level fields: `id`, `archived_at`, `auth`, `created_at`, `metadata`, `type`, `updated_at`, `vault_id` and `display_name`. Together they describe a credential stored in a vault.

```json
{
  "id": "vcrd_011CZkZEMt8gZan2iYPQfSkw",
  "archived_at": null,
  "auth": {
    "mcp_server_url": "https://example-server.modelcontextprotocol.io/sse",
    "type": "static_bearer"
  },
  "created_at": "2026-03-15T10:00:00Z",
  "metadata": {
    "environment": "production"
  },
  "type": "vault_credential",
  "updated_at": "2026-03-15T10:00:00Z",
  "vault_id": "vlt_011CZkZDLs7fYzm1hXNPeRjv",
  "display_name": "Example credential"
}
```